Three back-office services at a ski resort write snow reports with Claude, one each in C#, Go and Java. All of them call out through a gateway that checks a token, and they also carry an API key for the Claude API behind it. The upgrade plan lists them as "version bump only."

That estimate is too low for API version `2026-10-21`. C# SDK v12, Go SDK v1 and Java SDK v2 sent both secrets, each in its own header. In C# v13, Go v2 and Java v3, a key and a token share a header, so a client holds a single credential. Setting two throws in C# and Java, and it makes every request fail in Go.

Each service needs an edit that sets `X-Api-Key` as an explicit header next to the token. The gateway also has to remove its `Authorization` header before forwarding.